**SNOMED CT Terminology: tool count**

The SNOMED CT Terminology connector, which gives Claude access to the SNOMED CT clinical terminology, has 15 tools. Most are named with either the `snomed_` prefix or the `snowstorm_` prefix. Four tools carry neither prefix, and like every other tool in the connector they are read-only:

```
fhir_metadata
list_terminologies
server_capabilities
server_health
```